The operations lead at a furniture wholesaler is an Owner on a Claude Team plan. He wants twelve sales reps to check stock levels from their chats, and the quickest key at hand is his own, which can also rewrite prices. He assumes each rep will be held to their personal rights in the inventory system.

That assumption is wrong for a custom connector (a link from Claude to a remote MCP server) that is set up with an API key or other fixed credential. On Team and Enterprise plans, everyone who uses such a connector reaches the service with that same credential, so every rep would carry his level of access. He should configure the connector with a credential limited to what members should access, in this case one that covers stock lookups and leaves out price changes.